**Do teammates need a Claude seat to mention Claude in Slack?**

No Claude account or seat is needed to mention `@Claude` in a Slack channel with Claude Tag. By default, that opens it to everyone in the workspace. An organization that wants to narrow the group can do so, and Claude then declines members who fall outside the limit. The control for this is the member access setting.